The review level in Code Review, Claude's GitHub pull request review feature for Team and Enterprise plans, sets how thorough each review is. A more thorough review costs more. There are three levels:

* **Quick**: a lighter pass, the fastest level and the lowest in cost.
* **Standard**: balanced depth, speed, and cost. This is the default.
* **Deep**: the most thorough pass, which takes the longest and costs the most.